Each time Luis, a QA tester, receives a new remote MCP server to check, he opens its published JSON description in one window and retypes the URL and headers into his testing tool in another. That description is a Server Card (SEP-2127), and the MCP Inspector web client has worked with cards directly since version 2.21.0. It does three things with them.

It imports a server from its card, through **Add Servers → Import from Server Card…**. It shows a connected server's card beside the live connection, in the **Server Card** section of **Connection Info**, for Streamable HTTP and SSE connections. It also checks how a card is hosted, through **Check** in the import dialog or **Run hosting checks** in Connection Info. When card and server disagree, Luis trusts the live value, since a card is only advisory.